**`/claude-for-msft-365-install:debug`**

`/claude-for-msft-365-install:debug` diagnoses deployment issues with the Claude Office add-in. The problems listed for it are stale config, connect failures and a missing add-in. The command ships in `claude-for-msft-365-install`, Anthropic's admin plugin for configuring the add-in to call Vertex AI, Bedrock, or an LLM gateway in place of Anthropic's API.